**Minimal instructions in Agent Skill authoring**

Minimal instructions are just enough content to close the gaps identified for an Agent Skill and to pass its evaluations, which are test scenarios built around those gaps. The evaluations are created before any extensive documentation. Reversing the order is risky: an author who writes at length first may document imagined problems and anticipate requirements that never materialize.